**Advisor aliases `fable`, `opus` and `sonnet`**

The aliases `fable`, `opus` and `sonnet` are accepted values for Claude Code's deprecated advisor, the second model that Claude consults during a task. Each resolves to Claude Code's default version for that model family:

```json
{
  "advisorModel": "opus"
}
```

A full model ID such as `claude-opus-5-5` or `claude-haiku-5-5` is also valid. Haiku 4.5 is a special case: as the main model it can call an advisor, but it can't act as one. Haiku 5.5 can be the advisor on Claude Code v2.1.293 or later.